An admin may notice a row for a Claude Academy course where the status reads Completed rather than Badge earned and the badge date is blank. A deleted badge produces that combination, and it lasts until the learner claims a new one. The blank field is the `badge_issued_at` column and the status is the `state` column, both part of the Org reports CSV that organizations download from Claude Academy.